Two sandbox flags are off limits when starting Remote Control from the Claude Code command line. Both the positive form, `--sandbox`, and the negative form, `--no-sandbox`, are unsupported there. Depending on which one you typed, Claude Code answers with `--no-sandbox is not supported by claude remote-control` or `--sandbox is not supported by claude remote-control`, identifying `claude remote-control` as the command that lacks support.